Sometimes users in a Claude organization want copies of their own chats, and exporting the entire organization is unnecessary. An Owner or a Primary Owner can permit these personal exports by going to Organization settings > Data and privacy, finding the "Data management" section, and switching on "Allow members to export their own data."